The weather and finance values produced in the Claude Cookbook's November 24, 2025 tool search recipe are mock data, not live results. To keep the Python demonstration self-contained, tool calls go to a function that branches on the tool's name, for example `if tool_name == "get_weather":`, and returns a `json.dumps(...)` string. Production code would replace this with calls to real APIs or services. The placeholder function is `mock_tool_execution(tool_name, tool_input)`.